At a fintech startup on Claude Team, product managers work in claude.ai and Cowork while engineers work in the Claude Code command line. The operations lead has a release-notes plugin that both groups want, and he is planning to maintain two copies, one per audience.

One plugin is enough. An organization can roll out a single plugin so that it reaches members in claude.ai and Cowork as well as developers in the Claude Code command line. Two separate controls are involved in planning this. On Team and Enterprise plans, Owners set a plugin's availability for claude.ai and Cowork in **Organization settings > Plugins & skills**, and plugin policy for the command line is set with Claude Code managed settings. The organization decides between those controls or uses the two together. The Claude guide titled "Roll out a plugin to your whole organization" covers that decision.